**`defaultToAgentsView` in Claude Code**

The `defaultToAgentsView` setting changes what `claude` does when you run it with no arguments: instead of starting a new conversation, it opens agent view, the research-preview screen that lists your background sessions. In the `/config` menu of a regular `claude` session, the setting is labeled **Open agents view by default**. You can also set the key without opening the menu:

```text
/config defaultToAgentsView=true
```

Exit the session afterward. The next time you run `claude` by itself, you get agent view where the new conversation used to be.